**Planning a document question-answering pipeline with Claude on Google Cloud**

Picture a pipeline that counts tokens, reads PDFs and images in several languages, returns cited answers and processes work in batches. Each need maps to a listed feature: token counting, PDF support, vision, multilingual support, citations and batch processing. The Files API, search results, and custom or pre-built Agent Skills can join them. Tracing is covered by OpenTelemetry at both the API and SDK level, and SDK middleware and data residency are offered too. All are non-beta features of Claude Models on Google Cloud (Anthropic managed), the Anthropic-run Claude API billed by Google Cloud. Model support is stated per feature page.